Five destinations are available when Claude writes and schedules social posts through this connector: LinkedIn, X, Instagram, TikTok and YouTube Shorts. Media can come from two places, a URL or the user's own computer, and both images and video are supported. The connector is Ordinal, listed in the Claude marketplace, and `ordinal_create_upload`, `ordinal_get_upload` and `ordinal_create_post` are among its tools.